**Q: Which import lines make Claude load its Anthropic API reference skill? We have one Python service and one Node service.**

Both services qualify if they import an Anthropic SDK. The `claude-api` skill, an Agent Skill with reference docs for the Claude API and Claude Managed Agents (beta), activates automatically when code imports `anthropic` in Python or `@anthropic-ai/sdk` in TypeScript or JavaScript. No command is needed once one of those imports is in the code.

The trigger is specific to Anthropic's packages. If the Node service imports a different vendor's AI SDK instead, OpenAI's for example, that code does not activate the skill. You can still bring it in by hand by typing `/claude-api` in any environment where the skill is installed.